A university web team has an agent that crawls department pages and repairs dead links, calling tools again and again until it finishes. The developer wants the model to know how much room it has for the job, and built the loop on Claude Haiku 4.5 without ever stating a limit. Now the agent is moving to Claude Haiku 5.5.

One behavior change matters here: context awareness tags aren't injected on Claude Haiku 5.5, which differs from Claude Haiku 4.5. A loop that leaned on those tags no longer gets them. The feature that fits is task budgets, which give Claude Haiku 5.5 an explicit budget for an agentic loop, meaning a repeated cycle of model turns and tool calls such as this link repair run. Task budgets are in beta, which the team should weigh before depending on them.